# Design note: a host application that loads skills over MCP

This note covers four points for a host built on the Model Context Protocol (MCP) Skills extension, `io.modelcontextprotocol/skills`. A skill here means a directory with a `SKILL.md` file and optional supporting files, served by an MCP server.

**Who picks a skill.** The extension mandates no user interaction model, so the host application determines how skills are exposed to the model and to the user. Two routes are open: the model can select a skill from its name and description, or the user can select it explicitly.

**How a skill gets loaded.** A `resources/read` of `SKILL.md` is not activation. Loading happens when the host routes that read through its skill-loading path, which verifies the content and applies any required user approval before the skill is placed in model context.

**What the host stores as a key.** A skill is identified by two parts: the identity of the server it came from and the skill URI. The name is only a label and carries no uniqueness guarantee. Two servers could each offer a skill named `code-review`, even at the same URI `skill://code-review/SKILL.md`, and these would be different skills. Hosts MUST keep both server identity and URI in their registries, approvals and caches.

**What the cache fields mean.** Every `skills/list` and `skills/get` result MUST carry `resultType: "complete"`, `ttlMs` and `cacheScope`, for example:

```json
{"resultType": "complete", "ttlMs": 300000, "cacheScope": "public"}
```

These cache fields speak to freshness and sharing only. They do not provide content integrity, so the host cannot rely on them to check that content is intact.